Efficiency-first and capability-first are the two general approaches for choosing which Claude model to test first. They move in opposite directions. Efficiency-first starts on a faster, more cost-effective model such as Claude Haiku 5.5, and an upgrade happens only if a specific capability gap makes it necessary. Capability-first starts on a highly capable model, Claude Opus 5.6, and works on efficiency afterward.